**A 403 response when changing a workspace member's role**

Status 403 is among the outcomes of a role change made with the Claude API's Update Workspace Member endpoint (beta). Code handling this response should look at the `error.details.error_code` field of the body, because the endpoint can also produce the general HTTP errors shared by all methods. The specific code that Update Workspace Member pairs with 403 is `sandbox_egress_restricted`.